**Asking Claude for an answer without an internet search**

Some conversations need no current information, and searching counts toward usage limits. To keep Claude from searching in such a case, state the wish in the message, for example by asking it to explain a concept without searching online. This prompt-level instruction applies to web search in the Claude apps, the feature that supported models such as Fable 5 and Opus 4.7 use to fetch real-time data. On Team and Enterprise plans the feature is available only after an Owner or Primary Owner enables it.